**We don't issue client certificates. Does that rule out the `oauth_exchange` assertion callback in self-hosted Claude Managed Agents?**

It doesn't, because mutual TLS is only one of two options. The callback is the HTTP service that returns a signed assertion for short-lived gateway tokens, and the required `inference.credentials.assertion.auth.type` accepts `mtls` or `bearer_file`. In your case, use a bearer token stored in a file:

```yaml
inference:
  credentials:
    supplier: oauth_exchange
    assertion:
      url: "https://assert.example.com/issue"
      auth:
        type: bearer_file
        token_file: /run/secrets/callback-token
```

`token_file` is required with `bearer_file` and holds the path, not the token. With `mtls`, you'd instead supply two paths under the same `auth` key: `cert_file` for the server's client certificate and `key_file` for that certificate's private key.